Students on a cybersecurity training platform ask Claude about lab exercises, and the interface pastes whatever comes back into the answer pane. No branch in the code covers the case where the model declines a request, so a student would be left with nowhere to go. The platform is moving its Messages API calls from Claude Sonnet 5.5 to Claude Opus 5.6.

Every migration to Claude Opus 5.6, from any starting model, should plan for refusals and set up a fallback. Decide what the product does when a request is refused, and put the fallback in place before production traffic switches. One related step affects this team: when migrating from Claude Sonnet 5.5 or Claude Sonnet 5.6, replace any Sonnet model that you name as a fallback or as an advisor.